The teacher-facing template of the `k12-check-for-understanding` skill, in Anthropic's `anthropics/k12-teacher-skills` repository, follows a fixed order. It opens with the heading and the meta block, a grid of labelled rows about the standard. Next come the Focus callout and the "Progression & coherence context" callout. Each item then appears with its "Correct answer & interpretation guide". A box titled "What to look for across responses" closes the page. The CSS classes for the blocks after the heading are `meta`, `lc-focus`, `progression-ctx`, `item` and `look-for`.